# Design note: keeping screenshot coordinates aligned in a Claude Messages API service

**Problem.** Our service asks Claude for pixel positions on 1920×1080 screenshots and sends a logo alongside for context. Claude reports positions in the image it processes, so any server-side shrinking changes what a coordinate refers to.

**Decision 1: resize on our side.** Pre-resizing is the most dependable option. Once the uploaded file is the very image Claude works from, returned points apply to it with no conversion step.

**Decision 2: mark only the screenshot.** The `oversized_image` setting in an image block's `transformations` field applies to that block alone. The screenshot block looks like this:

```json
{
  "type": "image",
  "source": { "type": "base64", "media_type": "image/png", "data": "..." },
  "transformations": { "oversized_image": "error" }
}
```

The logo block omits the field and so gets the default, `"downsize"`. Shrinking a logo does no harm, and mixing the two settings in one request is allowed.

**Decision 3: size for all named models.** The rejection test uses the limits of every model on the request. An unresized 1920×1080 screenshot is within the high-resolution tier, but a standard-tier model rejects it with a target of 1456×819. Should we adopt the server-side fallback beta, one guarantee holds in each of its modes: an image set to `"error"` is not served resized.

**Outside the setting's scope.** Padding, format conversion and orientation correction still run normally. The API's hard limits also stay in force: 8,000 px on the longest side, plus a tighter per-image limit on many-image requests. Those produce separate rejections, and neither value of `oversized_image` gets an image past them, so even the logo has to respect them.